**Compaction needs more output room on Claude Opus 5.6**

Compaction, a beta feature, relies on a summary that the model writes, and Claude Opus 5.6 writes longer ones than Claude Opus 5.5. When `max_tokens` is low (`maxTokens` for Java and PHP, `MaxTokens` for C# and Go), the summary can end up cut off or absent. Set the value high enough to leave space for it.